**A short glossary for CMEK on Claude Platform**

**Customer-managed encryption key (CMEK).** A key that the customer manages and that Claude Platform uses to encrypt certain stored data. Enabling it has three kinds of effect: some data is encrypted with the customer's key, some features are turned off or changed, and some data stays encrypted with Anthropic's key. The entries here apply to Claude Platform; coverage on Claude Enterprise is described separately.

**Data at rest.** Stored data, which is what CMEK covers. Data that isn't at rest is encrypted with Anthropic's key.

**TTL (time to live).** How long a piece of data is kept before it expires. For CMEK the dividing line is 24 hours: data with a shorter TTL, cache for example, is under Anthropic's key and not the customer's.

**Standard data retention.** A workspace retention setting of 30 days. It is one of two conditions that allow a key to be attached to a workspace.

**Enterprise Frontier Safeguards (beta).** The other qualifying condition. A workspace that uses it can also take a key.

**Zero data retention (ZDR).** A retention arrangement that CMEK affects through the attachment rule above. A key can be attached only where the workspace has Standard data retention or uses Enterprise Frontier Safeguards, so a workspace that meets neither condition cannot receive one.

**Preserved records.** Specific records that Anthropic can preserve in three narrow cases, even when CMEK is in use. Anthropic's key encrypts them, and the customer's key does not.